Every time Olu, a backend developer, starts a coding session in Claude Desktop, he opens a menu and switches the conversation display to the same view. He repeats this a dozen times a day, and again when he works on claude.ai.

The default transcript view setting removes that chore. Claude Desktop v1.52386.0 (2026-09-10) added it for Code sessions, and it decides whether new sessions open in the Normal, Thinking, or Verbose view. Olu can set it in either of two places. He can pick a view under Settings > Claude Code, or he can open a session's Transcript view menu while his preferred view is showing and make the current view the default. The choice syncs between the desktop app and claude.ai, so he sets it once for both.